A developer at a school district wants to change the look of the lesson handouts her teachers receive, but she is unsure which file to edit without breaking what the handouts must contain. In Anthropic's `k12-teacher-skills` repository, the `k12-lesson-differentiation` skill splits those two jobs. Its output contract, `references/output.md`, is loaded at Step 5, before any document is made, and it loads on every path. Each rule in it is a hard requirement for the content of the skill's four documents. Appearance is settled elsewhere, by the file for the path in use: `rendering/claude-artifact.md` or `rendering/docx.md`. For a styling change she should look at those rendering files. For a question about what the documents must say, the output contract is the file to read.